Ahead of a merger, a procurement manager asks a supplier-management tool which of 300 contracts have a change-of-control clause. The developer wiring up the reply box needs to know what arrives, and when the answer is ready.

On Claude Managed Agents (beta), the agent handles this with a workflow run, a program it writes that runs many agents in session threads. The session's event stream shows this sequence:

1. `workflow_run.created` names the run "Find change-of-control clauses" and lists the phases "Read the contracts" and "Reconcile the findings". `workflow_run.status_running` follows.
2. Phase events mark each phase, and every thread the run creates sends `session.thread_created` with the run's `workflow_run_id`.
3. `workflow_run.status_ended` reports `{"type": "completed"}`.
4. The agent answers, "41 of the 300 contracts have one," and `session.status_idle` arrives with `end_turn`.

The answer comes after the run's end event, so the reply box waits for step 4.